**We've issued a new GitHub token. Do I need to start a fresh Managed Agents session to swap the one on my mounted repository?**

You can change it on the existing session. In Claude Managed Agents (beta), a mounted GitHub repository is a session resource with its own ID, so the job takes two PHP SDK calls: list the session's resources to get that ID, then update the resource.

```php
$listed = $client->beta->sessions->resources->list($session->id);
$repoResourceId = $listed->data[0]->id;

$client->beta->sessions->resources->update(
    $repoResourceId,
    sessionID: $session->id,
    authorizationToken: 'ghp_your_new_github_token',
);
```

This example takes the first entry in `data`, which works when the repository is listed first. In `update`, the resource ID is positional, while `sessionID` and `authorizationToken` are named arguments.